A notice to start a new conversation is what ends a turn that reaches the context window when an anthropics/commerce-agents session runs on a Claude 5.5 model, and anything longer is refused by the API. The model's context window is what a session runs on because the stored history on these models only grows: it is added to and never cut. That append-only handling belongs to the repository's Messages API runtimes.